"The call succeeded, so why is the record blank?" asks a Ruby developer whose library catalog app extracts book details with structured outputs on the Claude API. His error handler never fired, and `stop_details` was `nil`, so he concluded nothing had gone wrong.

The clue is in `stop_reason`. On models later than Claude 5.5, output that doesn't match the schema can end with `stop_reason: "schema_enforcement_failed"`, and that outcome isn't an error. The response has a 200 status code, and `stop_details` is `null` (`nil` in Ruby, `None` in Python, `Optional.empty()` in Java). On a stream, the `message_delta` event carries the stop reason, so streaming code checks there.

The result differs on some platforms and features. Amazon Bedrock returns a 400 error or ends the stream with an error, and message threads, batch results and OpenAI SDK compatibility each change what is received.